How a firm can adopt frontier AI while building safeguards at the same time was the theme of an interview Anthropic conducted with a KPMG executive who has more than a decade of work on KPMG's AI capabilities behind him. That executive is Todd Lohr, who brings AI to clients through products and platforms as KPMG US Vice Chair and Head of Client Technology & Innovation. The piece appeared on November 23, 2026, as a Claude Perspectives article titled "KPMG's Todd Lohr on AI when your data is also your clients' data."